**The managed settings approval prompt after Claude Code 2.1.224**

The managed settings approval prompt is the dialog in which Claude Code asks you to approve your organization's settings. Claude Code 2.1.224, released August 7, 2026, changed when it shows up. It stopped reappearing after you log in again or switch organizations. The condition is that the organization's settings are unchanged; the change applied only to that case.